A woman who runs a small online shop for handmade candles is planning the pages for her next product line. She already drafts her copy in Claude, and she wants to know which words shoppers type into search engines before she names anything. She would like to do that research in the same place where she writes.

Keyword Research by Markifact is a plugin listed in the Claude marketplace for this job. Its listing opens with the sentence "Research keywords in Claude." The plugin works through Markifact's Keyword Research MCP, the component that pulls the keyword data. According to the listing, that data includes search volume and keyword ideas, drawn from Google Ads Keyword Planner, Microsoft Ads, Semrush, Ahrefs or DataForSEO. The shop owner can find the plugin at https://claude.com/marketplace/plugins/keyword-research-by-markifact.